**`_detect_completion_signal()` in the Long-Horizon Coding Agent Demo**

`_detect_completion_signal()` is a function in `claude_code.py`, part of Anthropic's archived Long-Horizon Coding Agent Demo (the riv2025-long-horizon-coding-agent-demo repository). It recognizes error conditions by string matching in tool output. Three strings are treated as terminal conditions: "prompt is too long", "JSON buffer size" and "image size error". The demo is an autonomous agent that builds full-stack web applications from GitHub issues using AWS Bedrock AgentCore and the Claude Agent SDK.